The first apply of `anthropic_beta_claude_tag_slack_workspace` always clears any of `enabled`, `instructions`, `model`, `environment_id`, and `guest_policy` that you leave out of `settings`. For `anthropic_beta_claude_tag_slack_channel`, the first apply does this if the channel is already set up in Claude Tag. The Terraform plan warns that settings will be cleared but doesn't list the stored values. Import the channel or workspace first to see and keep them. Claude Tag's API is in beta, for Claude Enterprise organizations only.